**Recent errors** holds a short history of failed checks with your AI security server in Claude Enterprise Inference hooks. It keeps the latest 10 failures and empties itself once an hour has passed since the last one. An entry states when the failure happened, its error type, and a category: `webhook_error` for your endpoint or the connection to it, or `relay_error` for Anthropic's systems. Neither your endpoint URL nor any request content is ever shown in an entry.